An entry such as `{"type": "agent_toolset_20260401"}` belongs in an agent's `tools[]` array, but the declaration of a team does not. In Claude Managed Agents (beta), an agent becomes a coordinator, able to delegate to other agents within a session, through a separate field at the same level as `tools`, `system`, `model` and `name`. Both `agents.create()` and `agents.update()` accept it, so the team can be declared on a new agent or on an existing one. That top-level field is `multiagent`.